**Q: Can an MCP server hand out Agent Skills to a client? A colleague said that's already part of core MCP.**

A server can offer them, but the mechanism is an optional extension and not core. **Skills over MCP**, in the `modelcontextprotocol/ext-skills` repository, is the official Model Context Protocol (MCP) extension for discovering and reading Agent Skills from MCP servers. With it, a client discovers workflow instructions and reads their supporting files through MCP resources.

Skills over MCP is at the Beta stage, where real usage is welcome and breaking changes are expected to be rare and are documented. Its destination, either Stable or promotion into the core specification, is not yet stated. The client matrix on the MCP site shows implementation support.